The setup step of `/math-proof:siege`, the multi-agent skill in the math-proof plugin for Claude Code, prepares a new run by creating the run directory DIR and its subfolder DIR/judge/ with `mkdir -p`. The problem is then stored as DIR/problem.md. If it arrived as a file, `cp` copies it byte for byte; if it arrived as text in the invoking message, that exact text is written, with nothing added, removed or reworded. The skill directs Claude to read DIR/problem.md in full as its very next action, since the text goes into every judge brief and every worker prompt.